Hana runs her new action in the email agent demo from the anthropics/claude-agent-sdk-demos repository. It reports success, yet the panel she wrote never shows up on screen.

For a custom component that does not render, the demo's UI State and Components System has three checks. First, the component must be registered in `ComponentRegistry.ts`, found in `client/components/custom/`. Second, the browser console may show errors. Third, the component ID has to match between the action and the registry:

```typescript
// In ComponentRegistry.ts
const componentRegistry = {
  'my_component': MyComponent,
};

// In the action's return value
components: [{
  instanceId: `comp_${Date.now()}`,
  componentId: 'my_component',
  stateId
}]
```

Hana compares the registry key with the `componentId` that her action returns and spots `myComponent` in one place and `my_component` in the other.